Printing an inventory of what is attached to a Claude Managed Agents session needs one guard. Any loop that reads `entry.id` has to pass over memory store entries, which carry no ID, by testing the type against the Symbol `:memory_store`. The entries themselves are in the `.data` array returned by the Ruby SDK's beta method `client.beta.sessions.resources.list`, called with the session ID:

```ruby
listed = client.beta.sessions.resources.list(session.id)
listed.data.each do |entry|
  puts "#{entry.id} #{entry.type}" unless entry.type == :memory_store
end
```